A market research startup generates long industry reports with Claude and server tools. Its worker continues every paused report and retries any failed call without limit, and the team assumed that a whole report would be charged as one request.

With Resumable Messages (beta, header `resumption-2026-10-08`), one assistant turn spans several requests linked by a resumption token. The Claude API bills each request that it serves, retries included. Each resuming request also counts the earlier output as input. Because a turn can pause many times, the worker should set a budget for the turn and stop at its own limit.

Retries have a second effect: retrying a failed resuming request can run server tools again. For automatic resuming in the Python SDK, the limit on resuming requests per turn is set on the client, as in `Anthropic(middleware=[BetaAutoResumeMiddleware(max_resumes=3)])`.